**Sealed Safety Data stays unreadable wherever it is stored**

Sealed Safety Data is encrypted in Anthropic's format, and that holds when it sits in a bucket that your company owns. It covers the prompts, responses, and model reasoning of a workspace that uses Enterprise Frontier Safeguards, a beta on Claude Platform. Anthropic sends it to the location chosen under **Sealed Safety Data storage**, and your team can't read it there. Transcripts and Safety Cases, which are meant for your team to read, follow a separate setting named **Safety Case and Transcript storage**.